# Same Path, Different Guarantees: Memory Stores by Sandbox Type

Choosing where Claude Managed Agents sessions run also decides how memory stores behave. A memory store (public beta) is a persistent collection of text files listed in a session's `resources[]` with two required fields, `type: "memory_store"` and a `memstore_...` ID in `memory_store_id`. That entry and the directory `/mnt/memory/<store-name>/` are identical on both sandbox types. The differences lie underneath.

| Question | Cloud sandbox | `self_hosted` environment |
| --- | --- | --- |
| What is the directory? | A live FUSE mount | A downloaded copy, reconciled with the store on an interval |
| What enforces `"read_only"`? | The filesystem | The worker's `write`/`edit` tools and the upload path |
| Which resource types can sit beside the store? | `file`, `github_repository` | None; only `memory_store` is accepted |

Three consequences deserve attention before picking self-hosting.

First, the worker matters. `EnvironmentWorker`, the SDK worker offered in Python, TypeScript and Go, performs the download and the sync. The `ant` CLI worker does not mount stores, so a deployment built on it has to move to the SDK worker to use memory.

Second, the local copy is not authoritative. If it disagrees with the store at reconciliation, the conflict resolves in the store's favor.

Third, `"read_only"` is looser inside the sandbox, because a `bash` command can still alter the local files. On either sandbox type the restriction has to be requested: an entry without `access` gets `"read_write"`, and the agent may then create, edit and delete files in the store.

Platform can rule the option out altogether. Self-hosted environments on Claude Platform on AWS, and on Claude Models on Google Cloud (Anthropic managed), do not offer memory stores.